Two trust entries in the Claude Console puzzle the developer of a restaurant inventory assistant. One was created by hand for the ordering worker, and the other came from the dialog for creating an MCP tunnel. They show different permissions, and the developer wants to know what each one grants.

Both are federation rules in Workload Identity Federation, and each carries an OAuth `scope` that is granted on the tokens it mints. The default is `workspace:developer`, which gives the same access as a workspace API key. That is what the hand-made rule has if its scope was left at the default, and it suits a worker replacing such a key.

Some products lock the scope when a rule is created from their flow. The MCP tunnels create-tunnel modal is one example: its rules are scoped to `workspace:manage_tunnels`, which explains the second entry.